**Short, practical AI lessons for researchers**

Seven minutes is enough for even the longest lesson, and the shortest needs only two. In the majority of them, the learner works through an exercise directly in Claude. This format of 2-to-7-minute, mostly hands-on lessons belongs to AI Fluency for Scientists, the beta course for life scientists on Claude Academy.